Traffic on `localhost:8080` in an MCP tunnel deployment on Claude Platform, a research preview feature, is the cloudflared connector handing a request to the proxy. Before that point, the request left the Anthropic back end over outer mTLS, reached Cloudflare's tunnel edge, and crossed the open connection into your network. Afterward, the proxy uses the hostname to send it to the upstream MCP server, whose response travels back the same way. This sequence is the tunnel's request path.